`BetaRequestDocumentBlockParam`, found in `anthropic.types.beta`, is the type that takes over from `BetaBase64PDFBlockParam` in the `anthropic` Python SDK 1.x. The older name was removed. Both names describe an identical type, which makes the change a pure rename: the import line and every reference in the code need the new spelling.

```python
# 0.x
from anthropic.types.beta import BetaBase64PDFBlockParam

# 1.x
from anthropic.types.beta import BetaRequestDocumentBlockParam
```